Wei, a help desk supervisor acting as tenant administrator for a state archives agency, wants every employee with an agency email address to land in the same organization when signing in to Claude for Government.

A domain routing rule does this. Routing rules decide which organization a person is placed in at sign-in, and the Routing step of the tenant setup wizard has a form for creating one:

1. Set the **If** field to **Anyone with email domain**.
2. Select the agency's domain in the second field.
3. Select the organization in the **Then place in** field.
4. Click **Add rule**.

Wei's own address is on that domain, so the rule will also put him in the organization as a User the next time he signs in. His tenant administration stays intact.